# Design note: non-interactive git on Claude Code self-hosted runners

A runner in a Claude Code self-hosted environment (in public beta on Team and Enterprise plans) clones and fetches repositories itself as part of repository preparation. During those built-in operations it switches off the prompts that git, SSH and Git Credential Manager would normally show. Whatever credential mechanism you configure therefore has to succeed with no prompt.

| What the runner does | Consequence |
|---|---|
| Sets `GIT_TERMINAL_PROMPT=0` | Git never asks for a username or password. |
| Runs SSH with `BatchMode=yes` | SSH asks for neither a passphrase nor host confirmation. If you set `GIT_SSH_COMMAND`, the option is appended to it. |
| Sets `GCM_INTERACTIVE=never` | Git Credential Manager opens no sign-in dialog. |
| Clears `core.askPass` | An askpass helper, a program that supplies credentials to git, must be set through the `GIT_ASKPASS` environment variable. |

The third row has a history. Before Claude Code v2.1.229, repository preparation could hang on a Git Credential Manager prompt.

With prompts disabled, a bad or missing credential ends in failure instead of a question. When the git host rejects the credential, or none was configured, the runner retries a few times. If the repository is where the session pushes its results, preparation then fails. If the session merely reads from the repository, the runner can in some cases skip it.

These settings have a limited reach. They govern the runner's own clone and fetch, and the runner doesn't pass them into the session's environment, so git commands run inside a session don't receive them from the runner.